# Portal or API: Choosing How to Configure Zoom Webhook Subscriptions

The Zoom plugin in Anthropic's knowledge-work-plugins repository documents two ways to configure the subscriptions through which Zoom sends event notifications to an endpoint. Its webhook subscriptions reference assigns each a role.

| | Marketplace portal | Webhook Subscriptions API |
|---|---|---|
| Role given by the plugin | Recommended for setup | Programmatic management |
| Location | marketplace.zoom.us | Path `/webhooks/options` |

## Choose the portal when setting up

The portal route is a sequence of manual steps. From your app's page you navigate to Feature → Event Subscriptions, supply a name and an endpoint URL for the subscription, pick the events, and finish by saving and activating.

## Choose the API when code manages the subscription

All three API operations share the path `/webhooks/options` and differ by HTTP method. `POST` creates a subscription from a body holding `notification_endpoint_url` and `events`. `GET` returns the endpoint URL and the list of events. `PATCH` updates the subscription from a body holding an `events` array.

The plugin's JavaScript example performs the update with axios:

```javascript
async function updateWebhookSubscription(accessToken, events) {
  const response = await axios.patch(
    'https://api.zoom.us/v2/webhooks/options',
    { events },
    {
      headers: {
        'Authorization': `Bearer ${accessToken}`,
        'Content-Type': 'application/json'
      }
    }
  );
  return response.data;
}
```

The access token travels as a bearer token in the `Authorization` header, and the body is JSON. When the example adds new events, it calls this function with the existing events and the new ones together in a single array.